An invoice processing pipeline asks Claude Sonnet 5.6 for JSON that follows a fixed schema. Once in a long while, a job lands in the "unknown outcome" queue because the response ended for a reason that the code has never seen.

The value is `schema_enforcement_failed`. With structured outputs or strict tool use on the Claude API, Claude Sonnet 5.6 can return this stop reason in the rare case that a response doesn't match the schema. The earlier Sonnet and Haiku models that developers migrate from don't return it, so older handlers lack a branch for it.

The pipeline should discard such a response and retry a limited number of times. It should use a JSON output only when the stop reason is `end_turn`. On Amazon Bedrock, the mismatch produces an error instead of this stop reason, so a deployment there handles the case in its error path.